**A colleague told me that once a header is set on an Anthropic Go client it's fixed, so a different value means building a second client. True?**

No, one client is enough. In the Anthropic Go SDK, `option.WithHeader` works at two levels. Given to `anthropic.NewClient()`, it attaches the header to all of that client's requests. Given to a single call under the same header name, it overrides the client's value for that request.

```go
client := anthropic.NewClient(
	option.WithHeader("X-Some-Header", "custom_header_info"),
)

message, err := client.Messages.New(context.TODO(),
	anthropic.MessageNewParams{
		MaxTokens: 1024,
		Messages: []anthropic.MessageParam{
			anthropic.NewUserMessage(anthropic.NewTextBlock("Hello")),
		},
		Model: anthropic.ModelClaudeOpus5_6,
	},
	option.WithHeader("X-Some-Header", "some_other_custom_header_info"),
)
```

This call sends `some_other_custom_header_info`. Calls made without the per-request option carry the client's `custom_header_info`.